A container with image-processing libraries is the setup that gives the full benefit of Claude Fable 5.1's vision work on complex inputs such as dense charts. The model runs as an agent with access to the container, and the container holds the raw images or videos. It should also include basic image-processing libraries, with PIL and OpenCV as examples, so that the model can analyze, crop and visually verify iteratively.